Shoppers at an online garden store sometimes get unhelpful answers from a plant-care assistant built on the Claude Agent SDK. Lucía, the developer, can see each run in her observability backend but not what the shopper asked, so she has started copying questions into a spreadsheet from her own code.

The Agent SDK can export that text through OpenTelemetry. Setting `OTEL_LOG_USER_PROMPTS=1` adds prompt text to `claude_code.user_prompt` events and to the `claude_code.interaction` span, which wraps one turn of the agent loop (tracing is in beta). In Python:

```python
options = ClaudeAgentOptions(
    env={
        # ... exporter configuration ...
        "OTEL_LOG_USER_PROMPTS": "1",
    },
)
```

The variable can also be set in the process environment before the application starts. Prompt text is not recorded by default, and the variable should stay unset unless the observability pipeline is approved to store the data the agent handles.